**Which ID goes in the reply to a run thread?**

Use the ID of the call event itself. In Claude Managed Agents (beta), a thread of a workflow run (a background execution of the agent's program) sends its call over the primary stream, and `session_thread_id` tells you which thread asked. Reply immediately, since other working threads can keep the session `running`. This Python event approves a call:

```python
{
    "type": "user.tool_confirmation",
    "tool_use_id": event.id,
    "result": "allow",
}
```

The event's `id` is passed as `tool_use_id` (Java `toolUseId`, PHP `toolUseID`, C# and Go `ToolUseID`) or as `custom_tool_use_id` (Java `customToolUseId`, PHP `customToolUseID`, C# and Go `CustomToolUseID`).